While chasing a bug in a homebrewing recipe assistant on `claude-opus-4-8`, a developer wants to see which extra instructions the app injected into yesterday's chats. The app doesn't log them, so the developer looks for a server-side record of those `role` `"system"` entries in `messages`.

No such record exists. Mid-conversation system messages are a request-shape capability of the Messages API: they change what a request may contain, and they travel the standard inference path. Nothing is stored server-side once the response has been returned. To review injected instructions later, the app has to save them itself.

The feature is also eligible for zero data retention (ZDR), with the caveat that restrictions apply to Covered Models.